**How to prepare a Jupyter notebook for LlamaIndex routing with Claude Opus 5.5**

These steps follow the Claude Cookbook notebook "RouterQuery engine" (March 1, 2024), which uses LlamaIndex's `RouterQueryEngine` in Python to send each question to one of several query engines.

**1. Install three packages.** You need LlamaIndex itself, its Anthropic LLM integration and its HuggingFace embedding integration.

```python
%pip install llama-index
%pip install llama-index-llms-anthropic
%pip install llama-index-embeddings-huggingface
```

**2. Allow nested event loops.** Jupyter runs an event loop behind the scenes. Starting a second loop to make async queries nests one inside the other, which is normally not allowed, and `nest_asyncio` lifts that restriction. This step is necessary only in a Jupyter notebook, so skip it elsewhere.

```python
import nest_asyncio
nest_asyncio.apply()
```

**3. Provide your Claude API key.** The key goes into the `ANTHROPIC_API_KEY` environment variable. Replace the placeholder text with your own key.

```python
import os
os.environ["ANTHROPIC_API_KEY"] = "YOUR Claude API KEY"
```

**4. Create the language model object.** Import the `Anthropic` class from `llama_index.llms.anthropic` and name Claude Opus 5.5 by its model ID, `claude-opus-5-5`. The constructor call receives only the `model` argument, since the key was supplied through the environment in step 3.

```python
from llama_index.llms.anthropic import Anthropic
llm = Anthropic(model="claude-opus-5-5")
```

After these four cells run, the `llm` object is ready to be registered with LlamaIndex alongside an embedding model, and you can go on to load documents and build indices.